Godfrey Castro wrote an MCP server that notifies subscribers of upstream changes, building it against the finished specification. Before announcing which AI clients it works with, he plans to copy the names from a public compatibility table and skip testing.

The table is the MCP Extension Support Matrix, and it carries a caveat about the Model Context Protocol's Events extension (`io.modelcontextprotocol/events`), which delivers subscribed events by poll, push or webhook. Most of the Events implementations it lists were built before SEP-3415 reached Final status, and they track the draft specification. A row showing Events support therefore does not tell Godfrey that the client follows the Final version. He should treat each listed client as possibly draft-based and try his server against it before claiming that the two work together.